**PDF export for a customer one-pager made with Claude**

PDF export is the delivery method that works for any customer. Export the one-pager that Claude designed as a PDF and attach the file to your email. Sharing the design directly has two conditions. Your organization's settings decide whether decks and designs can be shared with people outside it, and anyone you invite by email also needs a Claude account.